A 200k context window lets a weather-style usage forecast visibly shift within a few turns, and that was the reason Claude Haiku 4.5 was picked for testing one Claude Code mod and taking its screenshots. The mod, which draws a live forecast of context use in the band above the prompt, was itself built with Claude working in Claude Code. It is called Token Weather and is shared in anthropics/claude-code-playground on GitHub.